**Q: Getting 404 when I fetch a Bundle Target in the Claude Tag API. The `target_id` came from an earlier response. Why?**

Get Bundle Target, in Anthropic's beta Claude Tag API, returns one Bundle Target, meaning one attachment of a Bundle to a Slack channel or Slack workspace:

```
GET /v1/organizations/claude_tag/bundles/{bundle_id}/targets/{target_id}
```

Two situations produce a 404 even with an identifier you once received. In the first, `target_id` identifies a Bundle Target of another Bundle, so it doesn't belong to the `bundle_id` in the path. In the second, the Bundle Target was detached. Check that the two identifiers in your URL belong together, then check whether the Bundle has since been detached from that channel or workspace.